**Q: I was under the impression that Claude Desktop asks about our policy only when a WSL session begins, so whatever it hears at launch is final. Is that still how it works?**

That depends on your version and on the first answer. For a Code session in WSL, Claude Desktop 18.19841.0 or later asks Claude Code at each start whether it applies your organization's Claude Desktop policy values. If Claude Code says no, Claude Desktop 19.56994.0 or later asks again after each turn, so the launch answer is no longer the last one.

Two conditions govern the per-turn recheck: Claude Code must have answered that it doesn't apply the values, and Claude Desktop must be at 19.56994.0 or newer.